**One retry loop for every failure**

An event-planning assistant continues paused itineraries on Claude API message threads, and its code answers any failure by sending the same request again. The on-call engineer wants to replace that with proper routing.

For Resumable Messages, the beta feature behind the `resumption-2026-10-08` header, a failed continue request is handled according to its type. An `error_code` that starts with `thread_` follows the message thread error table. A `resumption_` code, a 429 error or a 5xx error follows Resumable Messages troubleshooting.

The `thread_` branch needs one more step. Working through such an error can produce a newer response, and that response is handled as the next response of the turn. If the newer response paused, the app replaces its stored resumption token with the new one and uses that token from then on.